Off is the default state of citations for retrieved content sent to the Claude API as `search_result` blocks. A developer who sends three such blocks in one request and wants cited answers must turn citations on for all three, because mixed settings in a single request aren't allowed. The switch is the optional `citations` object on each block, with its `enabled` boolean set to true:

```json
"citations": {"enabled": true}
```